**If retention is 6 years, does switching on Anthropic's Compliance API today give me six years of history?**

It doesn't. The 6 years describes how long the Compliance API keeps an activity once it has been recorded. Recording is not retroactive: it begins when the Compliance API is first enabled for your organization, and activity from before that moment is not backfilled into the Activity Feed. If you enable it today, the history starts today.

Access Transparency events are the exception. For an organization enrolled in Access Transparency, those events are recorded even while the Compliance API is off, so the feed can include some that predate enablement.